Wei noticed that voting on his Model Context Protocol (MCP) proposal began a few days before the cutoff and will close just after it. He reasons that having started in time should let him slip the new feature in late.

MCP's release freezes grant no such exception. A freeze covers everything that is not yet merged at the moment it starts. A SEP (a proposal voted on by the Core Maintainers) that was already accepted, or whose vote was still open, follows the freeze like any other change. At soft freeze, 2.5 months before release, new features and substantial redesigns move to a later cycle.

Wei's work has a place to wait. Changes meant for future MCP releases stay in proposal branches or pull requests until the current release is published, so he should leave the change there for now.